"How the Claude Code team does code review," Anthropic's webinar scheduled for November 18, 2026, lists measurement among its announced topics. Specifically, the session was to explain how to measure human review time, with two other numbers serving as the guardrail: the revert rate, which tracks merged changes later undone, and the incident rate.